**Decision guide: a tool is out of reach in claude-tag-oncall**

In claude-tag-oncall, the oncall plugin for @Claude in Slack, tool access depends on agent connectors: credentials set up by a workspace admin, held by Claude and used directly. The plugin handles a gap in that access differently depending on the situation.

**Is the tool named in the oncall memory?** The oncall memory is the shared set of notes that every channel reuses, and its tools list records which connectors exist in the workspace. Being listed does not settle the question, because the plugin has Claude treat the list as a record of what exists and not as access it has.

**Is the data needed now, with no agent connector reaching it?** The plugin has Claude ask the people in the thread, once per audience, for a paste, an export, or a link pinned to the window.

**Is this an incident channel?** The `incident-init` skill, which loads the oncall memory into a new incident channel, states which data it is missing and how someone present can paste it. The middle of an incident is never the time to request a new connector.

**Does the team keep needing a tool that has no agent connector?** According to the README, the durable fix is a workspace admin adding the connector for Claude. That request belongs in `oncall-init`, the setup skill, run in the team's monitoring channel while nobody is under pressure.

**Did an investigation finish by leaning on pastes and exports?** Its final report closes with a single line recommending an agent connector for the missing tools. The README's reasoning is that agent connectors let Claude investigate and resolve issues on its own, and that even read-only access covers the whole investigating side.